**Writing optional arguments, descriptions and return values for a Python Claude tool**

A calendar tool needs a title but may receive no guest list or repeat rule. In the Anthropic Python SDK's function-based style, every argument gets a type hint, and optional ones default to `None`, as in `attendees: list[str] | None = None`. Descriptions live in the docstring, with one summary line and then an `Args:` entry per parameter. The result is a string.

```python
import json

from anthropic import beta_tool


@beta_tool
def create_calendar_event(
    title: str,
    attendees: list[str] | None = None,
    recurrence: dict | None = None,
) -> str:
    """Create a calendar event.

    Args:
        title: Event title.
        attendees: Email addresses to invite.
        recurrence: Dict with 'frequency' (daily, weekly, monthly) and 'count'.
    """
    return json.dumps({"status": "created", "title": title})
```

These conventions make up the idiomatic form for `@beta_tool`, the decorator used with the beta tool runner.